Zoom WebSockets are the more complex of two server-side event options to set up, according to the Zoom plugin's guide "Retrieve Meeting Details and Subscribe to Events". The reason given is that S2S OAuth, meaning Server-to-Server OAuth, is required. The same comparison describes webhook setup as simpler, with the entry "Simpler (just endpoint URL)".